**When the result file cannot be read or written**

A subagent's finished result survives a failed save in Anthropic's orchestration-mode example (Claude API, Python SDK). If recording it in the journal, the local JSON file used for resuming runs, raises `OSError`, the code prints a log line and returns the result anyway. Reading degrades gently too, because a file that cannot be opened or parsed, signaled by `OSError` or `json.JSONDecodeError`, counts as an empty dict. Write errors are caught in `journaled`, and read errors in `_load_journal`.

```python
try:
    ...  # write the journal
except OSError as error:
    print(f"[journal] write failed: {error}", file=sys.stderr)
return result
```